**`"oversized_image": "error"` when dimensions are unknown**

`"oversized_image": "error"` in an image block's `transformations` field also rejects an image whose dimensions the Claude Messages API cannot determine. Such an image is not passed through to the model. The error differs from the resize message that names a target size: it reports that the image's source dimensions could not be determined. No image carrying the `"error"` value reaches the model resized.